# Worked example: the advisor passes over the save

An advisor runs `/pre-meeting`, the review-prep skill in Anthropic's Claude for Financial Advisors plugin, for the Henderson Family on 2026-06-24. BlackRock Advisor Center is the connected analytics platform, and nothing is saved there for the household.

**The name.** The skill's pattern is `"{Household Name} — Pre-Meeting {YYYY-MM-DD}"`, which gives a saved household called "Henderson Family — Pre-Meeting 2026-06-24". The three parts let the advisor find it, see which skill made it, and tie it to this prep. No earlier save would be overwritten.

**The request.** The skill has Claude ask rather than announce. The line says that these holdings would be saved to the advisor's Advisor Center library under that name so that risk and stress-test analytics can run, that the save can't be deleted afterwards, and that the advisor can approve it or leave the analytics out. It is brief enough to settle in a word. A question about an unresolved position sits above it.

**The reply.** The advisor answers the position question and says nothing about saving. The skill treats this as a no: no save, no analytics, and no second ask in this conversation.

**The document.** It reads as though the platform were never connected, with no "pending", gap line or substitute figure. The Data Note, Executive Summary and Portfolio Review do not mention the omission, since a mention would suggest to readers that something is still owed. One line in the closing chat message explains that the analytics run only on a saved portfolio and what a yes would do.

**The change of mind.** The advisor then asks for the analytics. That request is now agreement, because the close has explained what they need. Claude is to save, run them and fold the results into the file already written.